**Briefing: Claude Code 2.1.110 and 2.1.111 for teams on Bedrock, Vertex and Foundry**

*Subject.* Four changes in Claude Code, Anthropic's agentic coding tool, concern people who configure and operate it. They cover setup, session recap, debugging and retries.

*Setup commands.* Release 2.1.111 improved `/setup-vertex` and `/setup-bedrock` in three ways. They display the actual `settings.json` path when `CLAUDE_CONFIG_DIR` is set. On a re-run, they seed the model candidates from existing pins. For supported models, they offer a "with 1M context" option.

*Session recap.* Recap gives context to a user returning to a session. Release 2.1.110 enabled it for users whose telemetry is disabled, namely those on Bedrock, Vertex or Foundry and those using `DISABLE_TELEMETRY`. Opting out is done in `/config` or with this variable:

```bash
CLAUDE_CODE_ENABLE_AWAY_SUMMARY=0
```

*Debug logging.* The `OTEL_LOG_RAW_API_BODIES` environment variable was added in 2.1.111. Its purpose is debugging, and its output is the full body of API requests and responses, emitted as OpenTelemetry log events.

*Retries under load.* Version 2.1.110 carried a cap on non-streaming fallback retries, and version 2.1.111 removed it. According to Anthropic's changelog, the cap exchanged long waits for more outright failures when the API was overloaded, which is why it was reverted.